A systemic attribute mapping problem is the diagnosis when most or all people provisioned to Claude from Google Workspace share the same email format mismatch between SCIM provisioning and single sign-on. Its fix is made in the SCIM attribute mapping of the identity provider (IdP). When just one or two people are affected, the issue is likely specific to those accounts, and the admin checks their profiles directly. This scoping step applies to Claude Enterprise plans and Console organizations that use SCIM provisioning.